**`set_trailing_cache_control`**

`set_trailing_cache_control(messages, max_breakpoints=3)` is Anthropic's example function for placing prompt cache breakpoints in a Claude computer use agent, from its May 13, 2026 best-practices article. It begins by popping every existing `cache_control` marker from the content blocks. It then iterates over messages and blocks in reverse and marks the most recent `tool_result` blocks as ephemeral, stopping at `max_breakpoints`.

```python
def set_trailing_cache_control(messages, max_breakpoints=3):
    """Place up to `max_breakpoints` ephemeral cache_control markers on the
    most recent tool_result blocks, after clearing any existing markers."""
    for msg in messages:
        for block in msg.get("content", []):
            if isinstance(block, dict):
                block.pop("cache_control", None)

    placed = 0
    for msg in reversed(messages):
        for block in reversed(msg.get("content", [])):
            if placed >= max_breakpoints:
                return
            if isinstance(block, dict) and block.get("type") == "tool_result":
                block["cache_control"] = {"type": "ephemeral"}
                placed += 1
```